**Q: Both skips in the Claude model × effort cost search look like bets on quality to me: skipping a row after a pass, skipping a column after a fail. Am I missing something?**

Only one is a quality bet. When tier k passes your eval's quality floor at effort e, the rest of that row is dropped on cost alone. Every higher-effort cell costs more than the pass, so none can beat it, whether or not it would clear the floor. That rule survives even when quality is non-monotonic in effort.

The fail rule is different. When tier k fails at effort e, you presume every lower tier fails at effort e too. That presumption depends on tier monotonicity, the assumption that a smaller tier won't pass where a larger one failed at equal effort.